An IT administrator has been asked to add a contract integration to Claude for the commercial team. First she wants an exact inventory of the actions it exposes, so that she can record them in her internal documentation.

The Juro contracts listing in the Claude marketplace supplies that inventory. Under the heading "Tools", it names seven tools for Juro's MCP server, the connection that gives access to contract intelligence directly from Claude:

- `create-contract`
- `download-document`
- `fetch`
- `graphql-search`
- `request-upload-url`
- `update-smartfields`
- `upload-document-version`

She copies the seven names exactly, in lowercase and with their hyphens. Beside them she notes what Juro says users can do through the server: search and analyse contracts, build reports, create contracts from approved templates, and edit and download documents without leaving Claude.